Publishing a Claude plugin means placing it in your organization's library. Once it is there, an Owner decides who can find it and who can install it. The feature is offered on Team and Enterprise plans, but being on one of those plans isn't enough: a member's ability to publish depends on the **Publishing** setting that an Owner has chosen for the organization.